While writing help text for a note-taking app, Kenji drafts the line: "Connect your Claude organization and your own settings carry over." A colleague asks whether that is true.

It isn't. The app offers linked billing (beta), which lets a customer link its Claude Console organization so that Anthropic bills it directly. The requests themselves run in the platform's organization, not the customer's. As a result, a customer's business associate agreement (BAA), encryption keys, and retention settings, including zero data retention, don't apply to linked requests. Content is handled under the platform organization's agreement with Anthropic.

Kenji should rewrite the line to say that linking moves only the billing. For the same reason, customers who need HIPAA, FERPA, or CMEK coverage shouldn't be linked during the beta.